Each hosting option of Claude Managed Agents assigns the sandboxes, the service, and the model to a host.

- **Cloud sandboxes (default):** Anthropic hosts all three.
- **Self-hosted sandboxes:** The sandboxes are yours, while the service and the model remain with Anthropic.
- **Self-hosted Managed Agents:** The sandboxes and the service are yours, and the model runs at Anthropic or at a provider that you select.

Sandboxes are the isolated workspaces where tools run. The service is the API, the agent loop, and the storage.